A chief revenue officer named Tomás has to justify a training budget to his finance director, who asks whether rehearsing calls shows up in closed business at all.

Tomás can cite two figures from Anthropic's case study of Yoodli, an AI roleplay platform built on Claude where reps practice conversations against simulated personas. Across Yoodli's customer organizations, reps who practice three or more roleplay scenarios per week close 23% more deals. The frequency is part of the claim, since the 23% describes reps at that level of practice and not every user. The second figure concerns onboarding: new sales hires ramp 40% faster across customer organizations. The case study credits such results to the combination of realistic AI conversations and consistent, structured feedback.